Every night, a backend job at an esports league is supposed to collect the match summaries that agents wrote in coaches' sessions. Run as a staff member with the `developer` role, it misses sessions that the person can't read.

On a self-hosted Claude Managed Agents server, the server API key reaches every file in the Files API, which is in preview, just as administrators do. The `developer` and `user` roles reach only their own uploads and the files of readable sessions. A job that uses the server API key can cover any session. With a Python SDK client pointed at the server, it lists one session's files like this:

```python
client = Anthropic()
session_id = os.environ["SESSION_ID"]
betas = ["managed-agents-2026-04-01", "self-hosted-files-2026-12-09"]

for file in client.beta.files.list(scope_id=session_id, betas=betas):
    if file.downloadable:
        print(file.id, file.filename)
```

The `downloadable` check skips uploads, which clients can't download. Any code that holds this key has the same full reach.